An engineering manager notices that her team reports bugs to their coding assistant in a single sentence. She wants a template showing how much more to include.

The appendix of Anthropic's guide "Scaling agentic coding across your organization" offers a "content-rich prompt example" for debugging with Claude Code. It opens with a one-line task:

```
claude-code --task "Debug authentication failure in user dashboard - getting 500 errors on login attempts"
```

That line is then paired with supporting material under separate headings: environment information, full error information, the browser console error, reproduction steps, expected vs. actual behavior, relevant code files, visual context, additional context, and a list titled "What I've tried". The manager can give her team those headings as a checklist to fill in beneath each short task statement.